**Claude Code binaries compiled ahead of time**

The Claude Code binaries for every platform were changed to be compiled ahead of time in version 2.1.339 (December 7, 2026). Two consequences came with this. First, the binaries ignore `BUN_INSPECT` and most, though not all, `BUN_OPTIONS` flags. Second, on Linux and macOS they need a stack limit of at least 540 KB.